**The runner image**

A runner image is the container image that runs Claude Code cloud sessions in a self-hosted environment, a public beta on Team and Enterprise plans. Anthropic doesn't publish a pre-built one. You build it yourself around the `claude` binary and add the toolchain your repositories depend on: language runtimes, compilers, package managers, and MCP (Model Context Protocol) sidecars. After building, push the image to your own registry so that your deployment can reference it.